`limits.model_call_timeout`, which defaults to 20 minutes, is the reference value for fixing long replies that fail on a self-hosted Claude Managed Agents server with streaming off. Raise the read timeouts of the model gateway to match it, and do the same for the gateway's proxies. This fix applies to servers on the `gateway` provider with `inference.gateway.streaming` off. On a server whose replies stream, gateway buffering is what needs attention instead.